**Version, beta and workspace values on a stop request**

The values `2026-10-21` and `managed-agents-2026-04-01` appear in Anthropic's sample calls that stop a work item in a self-hosted environment. The date travels in the string header `anthropic-version`, and the Managed Agents beta value travels in `anthropic-beta`, which holds an array of beta values. A workspace ID can be passed as a string too, through `anthropic-workspace-id`. All three are optional headers on the Claude API's beta Stop Work endpoint, `POST /v1/environments/{environment_id}/work/{work_id}/stop`.